Creating profiles is only half the setup for a company that offers Enterprise Frontier Safeguards (EFS) to its end customers, meaning its own customers. The traffic it sends to Claude also has to be tied to the right profile, and this happens request by request. The piece of information that makes the link is the user profile's ID, which the company includes on every request.